A `.skill` or `.zip` file that holds several files replaces an entire skill in Claude Desktop for Claude for Government, and it deletes any file of the skill that it leaves out. A new `SKILL.md`, the skill's instructions file, behaves differently. Whether the user uploads new instructions or saves the ones that Claude rewrites in Chat, the skill's other files stay as they are.